Before a redesign of a wedding-planning app ships, its developer wants to know what she is allowed to do with Claude's name and logo. They appear twice, on the login screen and on the payments page, and she assumes one set of rules covers both. With Claude Platform OAuth (beta), each button has its own terms.

The login screen uses the Claude sign-in button, and how she may use the name and logo there is set by the Linked Identity Terms at `https://www.anthropic.com/legal/linked-identity-terms`. The payments page uses the Linked billing button, labeled "Link your Claude organization". For that one, the Linked Billing Beta Terms at `https://www.anthropic.com/legal/linked-billing-terms` govern use of the Claude name and logo. The buttons look the same, yet since her app shows both, she needs to read both sets of terms and check each screen against the matching one.